**Feeding a stronger model's plan into a todo list**

For an agent's todo list, or any similar planning tool, to reflect guidance from a stronger model, that guidance has to arrive first. Developers arrange this by writing a funnel-in sentence in the executor model's prompt that names their planner tools and asks for the consultation ahead of them. The sentence supplements Anthropic's suggested coding prompt, which already encourages an early call. The consultation itself is a call to Claude's advisor tool, a Messages API beta with type `advisor_20260301`.